**Upgrade checklist: moving to Claude Opus 5.6 or Claude Sonnet 5.6 with effort set**

Use this list when an application sets effort, the control for how many tokens Claude spends on a response, and the plan is to replace Claude Opus 5.5 or Claude Sonnet 5.5 with the 5.6 version. The older pair is listed for effort on every cloud platform. The newer pair is not.

1. **Write down the platform and the API.** The Messages API takes `output_config.effort` on the request. Managed Agents takes `effort` on the agent's model object or in a session's model override.

2. **If the platform is Amazon Bedrock, look at the API first.** Amazon Bedrock is the one cloud platform where the two APIs disagree: 11 models for the Messages API and 17 for Managed Agents. On Claude Platform on AWS and on Claude Models on Google Cloud (Anthropic managed), both APIs name identical models.

3. **For Claude Sonnet 5.6,** the Messages API lists effort on each cloud platform apart from Amazon Bedrock, where the model appears under Managed Agents only. Microsoft Foundry (hosted on Azure) includes it.

4. **For Claude Opus 5.6,** the Messages API lists effort on Amazon Bedrock (bedrock-runtime), Claude Platform on AWS, both Claude Models on Google Cloud offerings and Microsoft Foundry (hosted on Anthropic). Two Messages API lists lack it: Amazon Bedrock and Microsoft Foundry (hosted on Azure).

5. **Keep the two Bedrock names apart.** Amazon Bedrock (bedrock-runtime) is a separate entry, and its Messages API list has both 5.6 models.

6. **Set effort explicitly and evaluate on your own use cases,** since the default level differs by model.